After merging two branches, Nadia finds that one plugin catalog has vanished from her web team's Claude Code setup, though its lines are still in `settings.json`:

```json
{
  "extraKnownMarketplaces": {
    "acme-tools": {
      "source": { "source": "github", "repo": "acme-corp/claude-plugins" }
    }
  },
  "additionalMarketplaces": {
    "web-tools": {
      "source": { "source": "github", "repo": "acme-corp/web-plugins" }
    }
  }
}
```

`additionalMarketplaces` is an alias, available on Claude Code v2.1.232 or later, for `extraKnownMarketplaces`, the key that registers plugin marketplaces. When one file sets both spellings, Claude Code uses the canonical value and ignores the alias, so only `acme-tools` counts here. The same rule covers `strictKnownMarketplaces` and its alias `allowedMarketplaces`.

Nadia's fix is to move `web-tools` under `extraKnownMarketplaces` and delete the alias block. A renamed key in a diff has a related explanation: Claude Code may rewrite `additionalMarketplaces` to `extraKnownMarketplaces` when it updates the file.